Before letting an automated cleanup agent loose on build servers, operations engineer Farida wants any shell command containing `rm -rf /` stopped before it runs. So far she has only a warning in the prompt.

In the Python Agent SDK, a `PreToolUse` hook, a callback registered for tool calls, can deny one. It inspects the Bash command and returns a deny decision with a reason:

```python
async def validate_bash_command(input_data, tool_use_id, context):
    if input_data["tool_name"] == "Bash":
        command = input_data["tool_input"].get("command", "")
        if "rm -rf /" in command:
            return {
                "hookSpecificOutput": {
                    "hookEventName": "PreToolUse",
                    "permissionDecision": "deny",
                    "permissionDecisionReason": "Dangerous command blocked",
                }
            }
    return {}
```

The three keys sit inside `hookSpecificOutput`: `hookEventName` identifies the event, `permissionDecision` set to `"deny"` blocks the call, and `permissionDecisionReason` gives the reason. Other commands fall through to `{}`. Farida registers the function under `"PreToolUse"` with `HookMatcher(matcher="Bash", hooks=[validate_bash_command])`.